A help desk router asks Claude which team should receive each ticket, then runs a regular expression over the reply to find "billing", "shipping" or "technical". The developer keeps patching the pattern to handle new sentences.

Writing a regex to pull a decision out of Claude's output is a clear sign that the decision should have been a tool call. Parsing free-form text to recover structured intent means that the structure belongs in a tool schema.

With tool use in the Claude API, the developer defines a routing tool whose schema has a field for the team and includes it in the `tools` array. When Claude calls the tool, the response carries a `tool_use` block with a JSON object of arguments. The router reads the team from that object, assigns the ticket, and returns a `tool_result` block.